"Not found" doesn't always mean that a Claude Tag Bundle is gone. A Bundle can exist, be changed by people in claude.ai, and still return `404` and stay out of list results in the Claude Tag API, the beta available only to Claude Enterprise organizations. That's the treatment for Bundles that Claude Tag manages for itself, such as a channel's own Bundle, which Claude Tag creates for a channel.